`forceLoginMethod` is a Claude Code managed setting that restricts login to a specific method. The restriction applies across the VS Code extension, the Agent SDK, `claude setup-token`, and `/install-github-app`. A value of `claudeai` or `console` should not be relied on to block other logins at the terminal's interactive login screen, which users reach by `/login` or during first-run onboarding. Before v2.1.212, only terminal logins applied this key or `forceLoginOrgUUID`.